**When exit code 1 fails a worktree operation**

A hook that exits 1 is enough to make worktree creation fail in Claude Code, because the `WorktreeCreate` event treats anything other than 0 as failure. Removal follows a similar rule with one added condition: a non-zero code fails it provided the directory is still there once the hook is done. That second behavior belongs to the `WorktreeRemove` event.